**The computer use tool and the 20-image threshold**

The computer use tool lets Claude see a desktop through screenshots and work it with mouse and keyboard. When you run it through the beta computer toolset in the Python or TypeScript SDK, a long run can build up a request carrying more than 20 images. Once a request crosses that count, the Claude API applies a stricter limit to every image in it. The SDK won't resize anything to meet that limit, so your desktop driver's image sizes need to allow for it.